**Q: Am I right that the design phase of How We Claude Code gives you several competing looks rather than one polished design?**

Yes. Phase 2 of the How We Claude Code workshop, in the `phase-2-planning/` folder of Anthropic's anthropics/cwc-workshops repository, produces four divergent visual design directions. All four are for the spec written in phase 1, which describes a no-account, link-based bill-splitting app. Each direction is rendered as static HTML mockups so that the options can be compared side by side. The folder ships as a prompt only, so the four directions appear when you run its `PROMPT.MD` file yourself.